**C#: `RunUntilDoneAsync()` on a tool runner**

`RunUntilDoneAsync()` returns, once awaited, the final message from a tool runner in Anthropic's C# SDK. The runner is a beta helper that executes Claude's tool calls automatically. It is created by `client.Beta.Messages.ToolRunner`, which receives a `MessageCreateParams` first and the tools as a second argument. Below, `getWeatherTool` and `calculateSumTool` are previously defined tools, and `TryPickText` picks out the text blocks.

```csharp
var client = new AnthropicClient();
// ...
var runner = client.Beta.Messages.ToolRunner(
    new MessageCreateParams
    {
        Model = Model.ClaudeOpus5_6,
        MaxTokens = 1024,
        Messages =
        [
            new BetaUserMessageParam { Content = "Weather in Rome? And 19 + 23?" },
        ],
    },
    [getWeatherTool, calculateSumTool]
);

var finalMessage = await runner.RunUntilDoneAsync();
foreach (var block in finalMessage.Content)
{
    if (block.TryPickText(out var textBlock))
    {
        Console.WriteLine(textBlock.Text);
    }
}
```